Which client a person uses decides the transport for reaching Claude Managed Agents over MCP. For claude.ai, which connects across the network, the entry point is `src/server-http.ts` with Streamable HTTP. For Claude Desktop or Claude Code, which launch the server as a subprocess, it is `src/server.ts` with stdio. Both files wrap the same nine tools registered in `src/tools.ts`, and one transport is chosen. This layout belongs to the TypeScript MCP server quickstart at `managed-agents/mcp-server-typescript` in Anthropic's claude-quickstarts repository.